**Why does `claude --plugin-dir` exit immediately on my company machine? It mentions `disableSideloadFlags`.**

Your administrator set `disableSideloadFlags` in Claude Code's managed settings. That setting turns off the flags that load plugins, agents and servers from arbitrary paths: `--plugin-dir`, `--plugin-url`, `--agents` and `--mcp-config`. Starting `claude` with any of the four makes it exit with messages like these:

```text
--plugin-dir is disabled by your organization's managed settings (disableSideloadFlags)
Plugins, custom agents, and MCP servers can only be loaded from sources your administrator has approved.
```

Switching from `--plugin-dir` to `--plugin-url` won't help, since the same setting disables both. Load the plugin from an approved marketplace (a plugin catalog your organization permits) instead, or ask your administrator to remove the setting.